**Worked example: one document's life with the grtwo-docs plugin for Claude**

The grtwo-docs plugin for Claude provides five tools, a tool being a named operation that the plugin makes available in a conversation. This example follows a set of meeting notes through all five, matching each tool name to the capability that the plugin's Claude marketplace listing describes.

1. **Publish.** A user has meeting notes written in Markdown and asks Claude to publish them. This is the job of `publish_document`. HTML would also have been accepted. The notes can go out as a public link or as a restricted one, and the publish returns a URL that the user can share.

2. **List.** A week later the user wants to see which documents they have. `list_documents` covers listing a user's documents.

3. **Retrieve.** To reread the notes, the user asks for their content. grtwo-docs retrieves content by slug, a short text identifier for a document, and `get_document` is the tool that corresponds to retrieval.

4. **Update.** The heading turns out to be wrong and one paragraph is out of date. The plugin can update both titles and body text, which corresponds to `update_document`.

5. **Delete.** Once the project has ended, the notes are no longer needed. `delete_document` matches the last capability, removing documents that the user has finished with.

Only the first step creates a new grtwo-docs link. The other four tools, `list_documents`, `get_document`, `update_document` and `delete_document`, deal with documents that already exist.